**`claude[bot]` and `claude-approvals[bot]` in Claude Approvals**

`claude[bot]` and `claude-approvals[bot]` are the accounts that post Claude's approving review when a Claude Approvals policy lets Claude approve. `claude[bot]` posts it in github.com repositories where the Claude GitHub App reports the check. `claude-approvals[bot]` posts it on a pull request that `claude[bot]` opened, once the Claude Approvals GitHub App has been added. Claude Approvals is a GitHub pull request check, in public beta on Team and Enterprise plans, that reports who still has to approve.